**Walkthrough: a first dream when there are transcripts but no memory**

Consider a team whose code-review agent on Claude Managed Agents has finished 40 sessions without a memory store of its own. The team wants to turn those transcripts into organized memory with a dream, an asynchronous job available in research preview on the Claude API after access is requested.

**1. Supply a store.** A dream takes two inputs, and one of them is a pre-existing memory store for Claude to verify, deduplicate and reorganize. With only transcripts on hand, create an empty memory store first and pass it as the `memory_store` input.

**2. Count the sessions.** The other input is a list of 1 to 100 sessions. All 40 fit in one dream.

**3. Create the dream.** In the Python SDK, with `client` as the SDK client, `store_id` as the ID of the empty store and `past_session_ids` as the list of 40 IDs:

```python
dream = client.beta.dreams.create(
    inputs=[
        {"type": "memory_store", "memory_store_id": store_id},
        {"type": "sessions", "session_ids": past_session_ids},
    ],
    model="claude-opus-5-6",
    instructions="Focus on coding-style preferences; ignore one-off debugging notes.",
)
print(dream.id)  # drm_01...
```

The `instructions` argument can be left out. The printed ID begins with `drm_`.

**4. Know what comes back.** The dream produces a new memory store, into which Claude folds the patterns and insights it mines from the transcripts. When the input store does hold entries, as it may on later runs, the new store also has duplicates merged and stale or contradicted entries replaced with the latest value.